**My laptop died and took the original spreadsheet with it, but I'd uploaded it to Claude's Files API earlier. Which call gets it back?**

None does, unfortunately. The Files API doesn't return the content of files you uploaded, and trying to download one produces a 400 error. Downloading is reserved for outputs that skills or the code execution tool created. You can recognize those files by their metadata, which shows `"downloadable": true`. In the Python SDK, this prints the metadata so you can check:

```python
file = client.files.retrieve_metadata(file_id)
print(file)
```

Your uploaded spreadsheet can still be referenced by its `file_id` in Messages requests from the same workspace, as long as it hasn't been deleted or expired.